**Why a plugin option may be missing from `/config`**

A user looking for a Claude Code plugin's setting in the `/config` panel may not find it for a few reasons. The installed version could be older than v2.1.269, the minimum for these rows. The plugin might not be enabled. Or the option holds a masked value or a list of strings, which are the `sensitive` and `multiple` cases and are excluded. Apart from those, a row exists for each entry in the plugin's `userConfig`.